**Q: I'm new to the Claude API and my Claude Haiku 5.5 call fails with a message about effort not being supported when thinking is disabled. What did I do wrong?**

You asked for `xhigh` or `max` effort in a request that also turns thinking off. The 400 `invalid_request_error` follows this template, with your effort value in place of `{level}`:

```text
output_config.effort '{level}' is not supported when thinking is disabled on this model. Use effort 'high' or below, or enable thinking.
```

Two fixes work. You can lower `output_config.effort` to `high` and keep thinking off. You can also keep your effort level and use adaptive thinking, which is what "enable thinking" means in this message: omit `thinking`, or send `{"type": "adaptive"}`. Claude Opus 5 and Claude Sonnet 5.5 return the same error for this combination.